**Two projects deleted, only one still listed**

*A teammate deleted two projects in claude.ai this morning. List projects in the Compliance API still shows one of them, while the other vanished. Why the mismatch?*

Most likely they were different kinds of project, and a user's delete looks different for each.

- **Classic project** (`is_coordinated` is `false`): it remains in the list, and `deleted_at` is set.
- **Project in the new projects experience** (`is_coordinated` is `true`): the API stops returning the project and its files. The remote sessions that the project held are deleted along with it.

For the second kind you won't get a listed record with `deleted_at` to look at afterward. Code for a Claude Enterprise organization that has both kinds should handle both outcomes.